Working out what an SMS sender requires starts with two inputs: the country and the number type, which can be 10DLC, toll-free, short code, local, mobile or alphanumeric sender ID. Claude can check those requirements and get a setup plan containing the required fields when it is connected to the Sent messaging connector. In Sent's tool list, compliance is handled by `compliance.requirements` and `compliance.setup_plan`.